Whenever a prompt passes 200k tokens, a parliamentary debate search tool takes a separate code path: it attaches an extra header and counts the request against a second quota table. The tool runs on Claude Opus 4.6, and a new maintainer asks whether the branch is still needed.

It is not. On March 13, 2026, the 1M token context window left beta for Claude Opus 4.6 and Claude Sonnet 4.6, at standard pricing. Requests over 200k tokens worked automatically on those two models, with no beta header required.

The second quota table can go too. That same day, Anthropic removed the dedicated 1M rate limits for all supported models, and standard account limits applied at every context length. The maintainer can send short and long transcripts through one path and track them against the account's standard limits.